**I see both "external sharing" and "email invitations" for Claude artifacts. Aren't those the same thing?**

They are two different ways to reach people outside your organization, and each has its own setting on Team and Enterprise plans. External sharing lets users publish an artifact that anyone outside your organization can open with a link. Email invitations let users invite named people outside your organization to a specific artifact. A deck meant for one particular client fits an email invitation, while a page for anyone holding the link fits external sharing. Email invitations aren't available for Education and K-12 organizations.